**Q: What does a tool definition need before I mark it strict for Claude Opus 5.6? We're on the Go SDK, if that matters.**

It must be a custom tool, and its input schema must fit the JSON Schema limitations. One such limitation is that every object in the schema must set `additionalProperties: false`. Add `strict: true` only to tools that qualify, and leave it off the rest.

In Go and C#, the schema field is `InputSchema`. Java and PHP call it `inputSchema`, and the API name is `input_schema`.

Strict tools bring two more tasks on Claude Opus 5.6: remove nonstandard schema keywords from your schemas, and handle output that fails the schema.